**Q: Does Anthropic have a hands-on exercise for building something like an on-call bot? I'd like to practice on an ops use case.**

Yes. Anthropic's `agent-sdk-workshop` repository includes a breakout exercise called the SRE / Incident Response Agent, located at `02-breakouts/sre-agent`. SRE stands for site reliability engineering. Participants build an on-call assistant that does three things: it investigates production alerts, it correlates metrics with deploys, and it walks through runbooks, the written procedures for handling known incidents. The aim is to automate the first five minutes of incident response. The exercise runs on mock data around a checkout service that is alerting on error rate, and most of the work consists of adjusting the agent's components and its system prompt.